Fatima is writing a dashboard for a tutoring company that shows lesson notes held in a Claude API memory store (beta). Fetching one note gives her its text, but listing notes or saving an edit does not.

The `view` query parameter explains the difference. It decides whether a `memory` or `memory_version` in the response includes its `content`. Retrieve operations default to `full`, while list, create and update operations default to `basic`. To get the text back from a save, she adds `view=full` to the Update a Memory URL:

```
POST /v1/memory_stores/{memory_store_id}/memories/{memory_id}?view=full
```

Listing works with `full` too, but under a limit: with `full`, list operations return at most 20 items per page. Fatima keeps the default `basic` for her overview screen, where she does not display note text, and asks for `full` where she does.